**Q: At which Claude Opus version did the context and output limits jump?**

The big step sits between Claude Opus 4.5 and Claude Opus 4.6. The Opus line falls into three tiers:

| Versions | Context window | Max output |
| :--- | :--- | :--- |
| Claude Opus 4.6, 4.7, 4.8, 5, 5.5, 5.6 | 1M tokens | 128K tokens |
| Claude Opus 4.5 | 200K tokens | 64K tokens |
| Claude Opus 4.1, Opus 4 | 200K tokens | 32K tokens |

The bottom tier is retired except on certain cloud platforms: Claude Opus 4.1 remains on Claude Models on Google Cloud (Google managed) and Bedrock, and Claude Opus 4 on the Google managed platform only. Both are priced at $15 input and $75 output per million tokens.